The job of the Swift package called Claude for Foundation Models is to place Claude inside Apple's Foundation Models framework as a server-side language model. It achieves this by conforming Claude to `LanguageModel`, the protocol the framework defines for models. The package is in beta and targets the server-side language model API that Apple introduced in the OS 27 betas, so its APIs might change during the beta. The code lives at `https://github.com/anthropics/ClaudeForFoundationModels`.